An architect at a logistics firm, Kwame, distrusts any protocol feature demonstrated in only one codebase. His teams work in different languages, and he asks whether MCP's push notification work will be shown in more than a single library.

The MCP Tasks and Events Working Group addresses this directly. It counts reference implementations in at least two Tier-1 SDKs as one of its success criteria, so one SDK alone would not satisfy it. A reference implementation here means SDK components that demonstrate server-initiated notifications and client-side callback handling. The criterion does not name which SDKs. For timing, Kwame can look at the related work item, "Reference implementation in Tier-1 SDKs," which has a target of End April, no status, and a champion listed as TBD.